Running three copies of the same reviewer takes only one slot on a coordinator's list of available agents, because each listed agent can be spawned repeatedly. The list itself is capped at 20 entries, with no more than one `self` entry for the coordinator. These limits apply to the multiagent roster in Claude Managed Agents (beta), declared in `subagents.predefined_agents`, shown here for the Python SDK with `reviewer` created earlier:

```python
"subagents": {"type": "enabled", "predefined_agents": [reviewer.id, {"type": "self"}]}
```